An iOS developer deciding how an app's screens should reach the Zoom Video SDK can follow a three-part layout: UI first, then a store, then the SDK. In this layout the SwiftUI or UIKit interface addresses a Session Store / Coordinator, and the store is the part that calls the Zoom Video SDK for iOS. The arrangement comes from the "iOS Architecture Concept" page in the video-sdk skill of the partner-built Zoom plugin for Claude, kept in the anthropics/knowledge-work-plugins repository on GitHub.